`items.auto_raise.reverts_to`, in the `anthropic_beta_effective_spend_limits` data source of the public beta Anthropic Terraform provider, says what reverting an automatic raise of a spend limit does. It has two variants. The `amount` variant restores the per-user limit the member had before the raise, given as a non-negative integer decimal string in the minor unit of the limit's `currency`. The `inherited` variant removes the limit so that an inherited one applies again.

```hcl
data "anthropic_beta_effective_spend_limits" "all" {}

output "reverts" {
  value = [for row in data.anthropic_beta_effective_spend_limits.all.items : row.auto_raise.reverts_to if row.auto_raise != null]
}
```